Questions about late-return fees keep failing in the eval of a Claude-powered car-rental chatbot. The developer added a fee table, then worked examples, then a paragraph of edge cases. Three rounds later the score for that feature is unchanged, and she is drafting a fourth addition.

In eval hill-climbing (iterating on an app against a fixed eval), this pattern is grinding content at a wall. After three rounds with no movement on a feature, more content is a mistake until she has asked where the failure lives. It may be the grader's, with acceptable answers marked wrong. It may be the harness's, meaning the code that runs the eval. Or it may be structural, a problem that extra prompt text does not touch.

She sets the draft aside and answers that question first. Writing more fee guidance comes back under consideration only after the check.